**Q: What kind of Claude account do I need to try auto-connect against my connector from start to finish? I'm a regular member of my company's organization.**

Ordinary membership isn't enough. End-to-end testing of Enterprise Managed Auth, the feature Claude calls auto-connect, needs two things: a Claude organization on a Team or Enterprise plan, and a sign-in as an Owner or Primary Owner of it.

You can use your company's organization, with someone in one of those roles running the test, or you can create a Team organization just for testing. Until either is in place, Okta's Cross App Access sandbox at xaa.dev can test your authorization server's JWT bearer grant and metadata discovery without a Claude organization.